`@anthropic-ai/google-cloud-sdk` (npm) and `Anthropic.GoogleCloud` (.NET) are dedicated packages for Claude Models on Google Cloud (Anthropic managed). The first supplies `AnthropicGoogleCloud` to TypeScript:

```bash
npm install @anthropic-ai/google-cloud-sdk
```

The second supplies `AnthropicGoogleCloudClient` to C#:

```bash
dotnet add package Anthropic.GoogleCloud
```

Both classes are versions of the beta SDK client, which resolves Google credentials and builds the base URL from the project, location and workspace ID.